**`.claude/worktrees/` and custom worktree locations**

This directory is where Claude Desktop stores Git worktrees, the isolated project copies used by Code tab sessions, unless you choose otherwise:

```
<project-root>/.claude/worktrees/
```

The setting that replaces it depends on the session type. For local sessions, change **Worktree location** in **Settings > Code** or **Settings > Claude Code**. For SSH sessions, change **Worktree folder** on the SSH connection.